**Q: Is Workload Authorization Grant something I can actually use yet?**

Yes, as a beta, and how you get it depends on the product. Anthropic's changelog announced on December 8, 2026 that Workload Authorization Grant (WAG), an open standard built on OAuth that gives each agent its own short-lived credential, became available in beta. For Claude Tag, WAG is in public beta. For Claude Managed Agents, it is in private beta, and you have to request access. A team working in Claude Tag can start by connecting its OAuth authorization server, while a team on Claude Managed Agents begins by asking to join the private beta.